**Fetching a skill's record from the command line**

Someone with an Anthropic API key and a skill ID can retrieve that skill in a single shell command. The ID goes at the end of the URL `https://api.anthropic.com/v1/skills/`, the key follows `Bearer` in the `Authorization` header, and the version header is set to `2026-10-21`:

```bash
curl https://api.anthropic.com/v1/skills/$SKILL_ID \
    -H 'anthropic-version: 2026-10-21' \
    -H "Authorization: Bearer $ANTHROPIC_API_KEY"
```

This command is the curl form of the Claude API's Get Skill endpoint.